Fifty dollars keeps turning up unassigned in a podcast network's show-by-show budget view. The show's claude.ai project has the tag `cost_code` set to `CC-4410` and cost $200 USD. A producer's research chat outside that project carries the same tag and cost $50 USD, yet the view reads $200 USD.

The developer built the view on a report by project tag in the Usage and Cost Analytics API. That report counts only project tags, so it shows $200 USD for `CC-4410` and lists the rest with no value. A report with chat and session tags also counts tagged chats and sessions, and its total for `CC-4410` is $250 USD. To get it, group by `tags.claude_apps[cost_code]`.

The report by project tag remains the right choice when only project tags should count. Reports with chat and session tags are in beta for eligible Claude Enterprise organizations.